Connecting this transcription plugin to Claude involves two decisions. One is whether usage draws on the user's plan, with minutes and limits identical to those on the website, or on their API credits. The other is how much Claude is allowed to do. Both choices apply to the user's own account, because Scriptivox works through that account.